**From two copied values to a running MCP tunnel stack**

Two trips to the Claude Console, one round of `openssl`, two YAML files and one start command bring up a Claude Platform MCP tunnel (research preview) by hand. The first trip collects the token and domain. After scaffolding and certificate generation, the second trip registers the CA. Next come `config/mcp-proxy.yaml` and a `docker-compose.yaml` holding only `cloudflared` and `mcp-proxy`, plus a sample server if wanted. These six steps make up the Docker Compose flow without programmatic access.

```bash
mkdir -p mcp-tunnel/{data,config}   # step 2
cd mcp-tunnel
docker compose up -d                # step 6
```